**Pairing session: two developers wire `curl` to an `ant` CLI login**

Tomás had signed in to the Claude API with `ant auth login`, using Anthropic's `ant` command-line tool, and wanted to send a request by hand. Mei read over his shoulder.

```bash
-H "x-api-key: $(ant auth print-credentials --access-token)"
```

**Mei:** That header is wrong for what you're sending. `x-api-key` is reserved for API keys, and the thing your command prints is an access token from your login.

**Tomás:** Where does the token go, then?

**Mei:** In `Authorization`, as a bearer token:

```bash
-H "Authorization: Bearer $(ant auth print-credentials --access-token)"
```

**Tomás:** Fixed. I belong to two organizations, though, and I can't remember which one I picked.

**Mei:** Run `ant auth status`. It tells you the organization and the workspace you're logged in to.

**Tomás:** It shows the one I wanted, and it also prints a warning.

**Mei:** It warns when an environment variable is overriding your login. A variable can take precedence over what `ant auth login` set up, so having logged in doesn't prove the login is the credential in effect. Look at what your shell exports, then run the status command again.

**Tomás:** Once this works, I'd like to paste the same line into our build pipeline.

**Mei:** Don't carry it over. Login credentials suit `curl` or another HTTP client outside CI, like this terminal. For calls to the Claude API from CI, the method to use is Workload Identity Federation, so the pipeline gets its own setup.